**Where do I run the `acme-guard` policy tests from, and what should I expect to see?**

The example Claude Code test file lives at `acme-guard/tests/guard.test.ts`. Run it from the `acme-guard` directory in your shell:

```bash
claude plugin test
```

The file holds two tests for `acme-guard`, a policy mod, meaning one an organization lists in `prependPlugins` so it can refuse other mods before they load. One test checks that it stops `runner`, an inline mod that starts a process with `$.process.run`. The other checks that it allows `reader`, an inline mod that starts no process. Both pass with the example policy mod for administrators as written. The output names each test and whether it passed, and the command exits with status 1 if a test fails.